An account manager looks after several subaccounts in Zoom and often handles requests for extras on top of the main subscription: adding one, changing it, or dropping it. A colleague is automating this and asks which permissions the app must hold.

Zoom calls these additional plans, and the Zoom plugin's granular scopes reference (in Anthropic's knowledge-work-plugins repository) lists master-only OAuth scopes for the three Zoom Billing endpoints that handle them. Subscribe subaccount to an additional plan uses `billing:write:subscribe_additional_plans:master`. Update an account's additional plan uses `billing:update:additional_plans:master`. Cancel additional plans uses `billing:update:cancel_additional_plans:master`. The reference gives no `:admin` alternative for them, and they are different strings from the base-plan scopes such as `billing:update:plan:master`, so the colleague requests these three by their own names.